`next dev` run directly on localhost is the first thing the road trip planner quickstart tells you to try when events arrive only in end-of-turn bursts. The quickstart, a Next.js chat built on a Claude Managed Agents session in anthropics/claude-quickstarts, streams each turn over server-sent events (SSE). Its debugging guide attributes the bursts to a proxy buffering the SSE response.